Key substitution is the shortcut to avoid when migrating a `limited` cloud sandbox in Claude Managed Agents (beta). It means taking out another organization's key and putting in an API key or access token from the session's organization, the one that runs the session. Calls that sandbox code makes with such a credential fall outside the agent's tool settings, approvals and budget, so the call itself should move out of the sandbox.